**Q: Which costs more in a Claude API agent: 300 extra words of reference text in the prompt, or one more trip to a tool?**

Expect the tool trip to cost more, provided the added text is cached and prompts no extra work. In one measured breakdown of per-case cost (the cost of running one eval case), a single additional tool round added roughly a third. Longer text that was inert, meaning it triggered no actions, was nearly free.

The caching condition is essential. The near-free result applies only to cached text. Check that cache breakpoints are set, that the cached prefix holds no dynamic content, and that responses show a nonzero `cache_read_input_tokens`. The one-third figure comes from a single decomposition, so use it to anticipate the shape of the result and re-measure on your own eval.